Resending an identical list after every GitHub rename, "to refresh Claude's memory of the names", is a habit at a furniture-configurator startup. It has no effect.

In the Claude Tag API, a beta for Claude Enterprise organizations only, a Bundle (access attached to a Slack channel or workspace) stores each repository's name as of the last change to the list that holds it. That stored name affects when the API accepts a former name that another repository has since taken.

A request to Update Bundle Repositories that changes nothing leaves stored names as they were. A request that only removes entries also leaves them alone in two cases: the organization stores data outside the US, or it uses, might use, or couldn't be checked for a customer-managed encryption key (CMEK). The startup can drop the resend step, because only a real change to a list refreshes its stored names.